A coworking space's desk-booking app rechecks the same login token on every page load, and members get rejected about ten minutes after arriving.

The ID token from signing in with Claude, a Beta Service, is a signed JWT that expires 10 minutes after issue. The app must validate it before using any claims, and these claims describe the token itself:

- `iss` is `https://identity.anthropic.com/users`.
- `aud` is the app's client ID.
- `iat` and `exp` are the issue and expiry times.
- `nbf` is the time before which the token isn't valid.
- `jti` is the token's unique ID.

When the booking app needs a current ID token later, it can refresh, provided the sign-in included `offline_access`. An ID token from a refresh has fewer claims than one from a sign-in: it lacks `nonce`, `auth_time`, `email_verified`, and `amr`.